"Base64 sources only" is the note attached to Claude's PDF support on Amazon Bedrock, on Amazon Bedrock (bedrock-runtime), and on Claude Models on Google Cloud (Google managed). The feature is stable on all three, but the PDF has to be sent as base64-encoded data in the request instead of by URL or by Files API `file_id`. The Claude API, Claude Platform on AWS, and Claude Models on Google Cloud (Anthropic managed) also list the feature as stable, and they carry no such note.